**I've traded rates for years. My understanding is that the swap curve workflow in the LSEG plugin for Claude only draws the curve and stops short of trade ideas. True?**

That's mistaken. The Swap Curve Strategy workflow of the LSEG plugin for Claude goes past curve construction and gives DV01-neutral trade recommendations. It starts by building a full swap curve with government and inflation overlays. It also computes curve metrics, with 2s10s slope and butterflies as the listing's examples. So the output covers the curve, the metrics and the recommended trades. Swap Curve Strategy is one of the plugin's Fixed Income & Rates workflows.